**An unchanged `updated_at` in the Claude Tag API**

`updated_at` can stay the same on a Slack channel after two kinds of change. Attaching or detaching a Claude Tag Bundle doesn't move it by itself, so attachments are tracked by checking where the Bundle is attached. It also might not move when a person changes the reply mode of a channel shared across workspaces of an Enterprise Grid. Both exceptions apply to the Claude Tag API, which is a beta for Claude Enterprise organizations.